When `transcripts_support` is the `check` of the only object in `error.details.failed_checks`, and `error.details.error_code` is `storage_verification_failed`, the Admin API's External Storage attach request has refused the bucket in `transcripts_storage` (Enterprise Frontier Safeguards, beta). Your next move depends on the bucket type. With Amazon S3, sending the request again doesn't help, and the object's `message` gives the reason. With Google Cloud Storage, do what that `message` says and then resend.